**Q: single-agent-loop-kit, step 4: what counts as "unclear"?**

Step 4 of the skill in Anthropic's single-agent-loop-kit is the step that replaces a handoff to a subagent with a tool call. Its result is called unclear when three things are true together: the new variant is worse by a single rep (one repeated run of a task), the drop is on a task that never calls the new tool, and the trace shows no cause for it.

In that case the recommendation is neither to keep nor to revert the change, but to run more reps, following "When a result is unclear" in the skill's `SKILL.md`. As with every outcome of the step, this is a recommendation made at the check-in, and the person decides.